**Q: Planning our move off Claude Sonnet 4.5 and Claude Opus 4.5. I assume the recommended replacements are drop-in and the dates are the same on every platform?**

A: Neither assumption holds. On Anthropic-operated platforms, Claude Sonnet 4.5 is already retired, and all requests to a retired model fail. Claude Opus 4.5 is deprecated on those same platforms. Partner-operated platforms set their own retirement schedules, so their dates can differ. The Deprecation history on the Model deprecations page lists retirement dates and recommended replacements. As for drop-in: the recommended replacements for both models don't accept a prefill, which is an `assistant` message that you write and put last in `messages`. Any request that relies on one will get a 400 error after the move, so rework those requests to end with a `user` message.